**Q: We want the leanest possible first request, so we plan to defer the whole tool set. What's the catch?**

A Claude API request in which every tool has `defer_loading: true` fails with a 400. The one exception needs two things together: the request sends the `inline-tools-2026-09-15` beta header, and `messages` contains a `tool_addition` block. That route has a price too, because the first tool defined by value then costs one full cache miss. You avoid both the error and that miss by keeping at least one non-deferred tool in `tools`. A tool search tool counts as that tool, so your design can defer everything else.